Web Search is the Claude feature that lets Claude look up current information on the web. Where a Web Search toggle exists, it has to be enabled before Claude can search. The new Claude experience works differently: it has no web search toggle, and Claude searches the web on its own when doing so helps. For career planning, Claude Academy treats Web Search as optional context that supports analysis with up-to-date information.